**My plan for a new tunnel route is to commit the values and let Argo CD auto-sync our primary cluster. Anything wrong with that?**

Two things, for a Claude Enterprise MCP tunnel. First, automated sync should be off in Argo CD while you go through the steps of adding a route, which is the mapping from a name to an MCP server's internal URL. Second, the primary cluster isn't enough if others exist: the steps are repeated on each cluster or host that runs the tunnel stack. Those steps are checking the proxy's server certificate, mapping the name to the server, checking the proxy settings, and finally applying the change to the running tunnel stack.